Command validation for the Claude API bash tool works best as an allowlist, which permits only named commands, rather than a blocklist, which misses any command its author didn't anticipate. Either way, treat the check as a tripwire for obvious mistakes. It is not an enforcement boundary. Actual control comes from isolation: the entire bash session runs inside a container or a virtual machine.